**Lab: build a Go client for Claude Models on Google Cloud (Anthropic managed)**

*Goal:* construct a client for the Anthropic-operated Claude API that is reached through a Google Cloud project. Go is one of eight languages with an SDK client for it, alongside Python, TypeScript, C#, Java, PHP, Ruby and Rust. All of these clients are in beta.

*Prerequisites:* first-time setup must be complete, meaning a Marketplace subscription, two enabled services and an Anthropic organization.

**Step 1. Find your module path.** Search the project's imports of the Anthropic Go SDK and note whether they include `/v2`. One path has to serve every import, because a mix doesn't compile.

**Step 2. Fetch the SDK.** Run only one of these commands. The second is for a project still on the bare path, and it needs v1.83.0 or later.

```
go get github.com/anthropics/anthropic-sdk-go/v2
go get github.com/anthropics/anthropic-sdk-go
```

**Step 3. Import the package.** On `/v2`:

```go
import "github.com/anthropics/anthropic-sdk-go/v2/googlecloud"
```

On the bare path, the import is `"github.com/anthropics/anthropic-sdk-go/googlecloud"`.

**Step 4. Construct the client.** `NewClient` returns two values, a `*googlecloud.Client` and an error.

```go
client, err := googlecloud.NewClient(ctx, googlecloud.ClientConfig{})
if err != nil {
    return err
}
```

**Check your work.** The client name should contain `googlecloud`. If it contains `vertex`, the code targets Vertex AI, the separate offering that Google operates.

*Alternative for shell work:* the `ant` CLI also supports the platform, and there is no client to construct with it.